**Q: I installed the Monta plugin for Claude a while ago and now the Monta tools are missing. The setup skill is only for first-time installs, isn't it?**

It covers more than the first install. The `setup` skill in the Monta plugin connects Claude to the Monta API and verifies the connection. Its description says to use it when the user installs the plugin, runs `/monta:setup`, asks how to get Monta API credentials, or finds that Monta tools are missing. Your situation is on that list, so you can run:

```
/monta:setup
```

The plugin requires a Client ID and a Client Secret, which are created in Monta Hub.